**Does a network need changes to accept Anthropic's requests?**

A system that places no IP restriction on connections from Anthropic services needs no change to receive them. The case is different when a firewall or IP allowlist limits who can connect, for example in front of a server that an MCP connector calls. Then the rules have to allow the ranges those requests come from, which are Anthropic's outbound IP addresses: `160.79.104.0/21` and `153.61.208.0/20`.